A zoo's IT team wants its Claude Enterprise security findings split into categories so that each technician can take one pile. The developer hopes to reuse the same headings that administrators see in the browser.

Those headings are not obtainable from the API. The Security posture page groups controls by product and does not derive its groups from sections alone. In the Compliance API response from `GET /v1/compliance/organizations/{organization_id}/security_posture`, the one grouping field is `section`, with values such as `identity_access`. Counting by it works and gives the team usable piles, although the rows will differ from the page's.

```python
from collections import Counter

failed_by_section = Counter(
    c["section"] for c in posture["controls"] if c["rating"] == "failed"
)  # posture is the parsed JSON response
```

Label the output as grouped by section, so that nobody expects it to line up with the page's product groups.